Debugging a production issue calls for targeted debugging rather than a loop that feeds Claude the same prompt repeatedly. The same caution against looping covers one-shot operations, tasks whose success criteria are unclear, and tasks that require human judgment or design decisions. This advice comes from the "Not good for" list in the help command of Ralph Loop, the Claude Code plugin implementing the Ralph Wiggum technique.